**What the Tines 3B connector for Claude does**

The Tines 3B connector lets Claude work directly in a user's tenant on Tines 3B, a platform for building agents, apps, and automations. According to its Claude marketplace listing, Claude can build workflows, run them, and ship them, and it can also manage the workspace around those workflows. All of this happens through a conversation, so the user can create, test, and ship on 3B without leaving Claude.